Mei, a systems administrator, is adding BigQuery to Claude Desktop on third-party inference. She expected the app to register itself with Google automatically. She also hesitates at the secret field, because she assumed an app installed on laptops could sign in with a client ID alone.

Both assumptions fail with Google's remote MCP servers. They don't support dynamic client registration, in which an app creates its own OAuth client, so Mei has to supply a client from her Google Cloud project. Google's token endpoint also requires the client secret, even when the client is of the **Desktop app** type.

Google doesn't treat a Desktop-app client secret as confidential. For that reason the Enterprise Admin Console stores it with the managed MCP server entry. Mei sets **OAuth** to **Bring your own client** and fills in both **Client ID** and **Client secret**.